**We built a lazy-auth MCP connector. Users at one customer never see the Connect card, yet the protected tools work for them. Is our 401 being ignored?**

It may be working as designed. Check whether that customer's organization has Enterprise Managed Auth configured for your connector. Under lazy authentication, your MCP server refuses a call to a protected tool (one that needs the user's account) when no valid token comes with it, and Claude ordinarily responds by showing an inline **Connect** card. When Enterprise Managed Auth is set up for the connector in the user's organization, that same refusal sets off a silent token exchange instead. Claude then retries the tool call automatically, and the user isn't shown a prompt.